**Q: On Claude Pro, what choices do I get for who can open my artifact? The menu just says "Only you."**

"Only you" is what the menu reads until you share the artifact. On Pro, Max and Ultra plans you can set it to "Only people invited" or "Anyone with the link." When you want particular people to have access on those three plans, you invite them by email, a feature that is in beta.

The Free plan shows the same two options and also reads "Only you" before sharing, but there the options apply only to docs, slides and sheets, and link sharing needs an account at least 30 days old.